**How to frame questions for the Helix GenoSphere plugin in Claude**

The Helix GenoSphere plugin, listed in the Claude marketplace, lets you query human genomics and longitudinal clinical data from the Helix GenoSphere™ dataset without leaving Claude. Longitudinal data follows patients over time. The marketplace page carries an "Add to Claude" link for the plugin.

**1. Decide whether your question starts from a gene or from a clinical concept.** The plugin's listed capabilities cover both.

**2. For a gene question, pick among the genomic capabilities.** You can query gene-level carrier counts, which tell you how many participants are carriers for a given gene. You can query pathogenic variants, meaning disease-causing genetic changes. You can also determine the target genes on curated panels, which are selected sets of genes.

**3. For a clinical question, look up the concept and ask for a count.** The plugin searches standardized medical vocabularies that cover conditions, drugs and labs. For any concept, you can obtain a privacy-protected patient count. A researcher interested in a particular drug, for example, could search the vocabularies for that drug and then request the patient count for the concept found.

**4. Know the tool names.** The plugin provides five tools:

- `get_variant_frequency`
- `check_gene_availability`
- `get_dataset_overview`
- `search_concepts`
- `get_patient_count`

The names of the first two refer to variants and genes, the third refers to the dataset as a whole, and the last two refer to concepts and patient counts.